A library volunteer is setting up a shared folder for a reading festival poster and needs to tell the committee which files to expect once Claude has made the artwork.

With the canvas-design skill from Anthropic's anthropics/skills repository, the canvas step ends in two files. The first is the artwork, output as a single, downloadable .pdf or .png file. The second is the design philosophy that was used, delivered alongside it as a .md file. That philosophy is the 4-6 paragraph written description of an aesthetic movement that Claude creates before making the art.

The pairing mirrors the skill's two steps, writing the philosophy and then expressing it on a canvas. The skill limits output to .md, .pdf and .png files, so the volunteer can tell the committee to look for those formats only.